After creating a route from Claude agents to a private course-catalog MCP server, a developer at an e-learning company searches its detail page for the ID of the login rule he picked during setup. It isn't there.

With MCP tunnels on Claude Platform (research preview, access by request), the federation rule used for programmatic access is org-level and not stored on the tunnel. Programmatic access lets the tunnel stack obtain credentials through Workload Identity Federation, and deploying that way needs two identifiers beyond the tunnel ID and domain.

The federation rule ID (`fdrl_...`) is on the **Rules** tab of the Claude Console's Workload identity page, at `platform.claude.com/keys/workload-identity?tab=rules`. The organization ID, a UUID, is on the Organization page at `platform.claude.com/settings/organization`. He copies the ID of the rule he selected and the UUID from those two pages.